**Twenty-four tools for contract management**

Twenty-four tools appear on one contract management listing in the Claude marketplace. Sorted by subject, four concern users and accounts, nine concern envelopes and templates, three concern recipients and reminders, four concern agreements and four concern workflows. Names such as `getAccount`, `updateEnvelope` and `triggerWorkflow` show the range. This tool set belongs to the Docusign plugin for Claude.